**Why SEP-2260 rejected a `sampling.standalone` flag**

SEP-2260, the Model Context Protocol (MCP) proposal created on 2026-02-16, turned down a `sampling.standalone` or similar capability on two grounds. The flag would add complexity for a use case with no known demand. It would also contradict the "nested" design principle, under which server requests operate reactively inside other client-initiated MCP operations, as when sampling happens while a server processes a tool call, resource request or prompt. SEP-2260 has Final status and records the accepted design, while the current specification carries the authoritative requirements.